**Q: I've run my own commerce agent for a while. If I point commerce-builder's review command at it, it converts the whole thing to Anthropic's reference design, doesn't it?**

It converts only what you select. `/review-commerce-agent`, a command in the commerce-builder Claude Code plugin from the anthropics/commerce-agents repository, works in three steps. It maps the agent you already run, compares it with the reference row by row, and then converts the rows you pick. In the plugin README's suggested path, this command and the rows it converts are the first step for anyone with an agent already running.